**Q: Claude Opus 4.6 seems to go back and forth forever before answering. Responses are slow and my thinking token count is up. What can I do?**

In some cases Claude Opus 4.6 thinks extensively, which inflates thinking tokens and delays the response. You have two options. One is lowering the Claude API's `effort` setting, which reduces overall thinking and token usage. The other is an explicit instruction that constrains its reasoning, such as:

```text
When you're deciding how to approach a problem, choose an approach and commit to it.
Avoid revisiting decisions unless you encounter new information that directly
contradicts your reasoning. If you're weighing two approaches, pick one and see it
through. You can always course-correct later if the chosen approach fails.
```